Which commands to run during a Claude Enterprise MCP tunnel leak response depends on the deployment tool, and a step's own directions override the defaults. On Docker Compose, work from the deployment directory of the install. With Argo CD, Kustomize or `kubectl apply`, fall back on the Helm instructions if nothing tool-specific is given. Those Helm commands assume `values.yaml` and the name `mcp-tunnel`, which you swap for your own install name if it differs.